Lower cost and latency on repeated prompts, with no change in what Claude writes back, is possible through a single Messages API setting. A developer who adds `cache_control` at the top level of a request, or on individual content blocks, receives the same response that an uncached request would produce. This holds because the feature behind that field, prompt caching, has no effect on how output tokens are generated.